**I pasted an old environment ID from our wiki into a Claude Tag update and got a 400. I expected 404 for something dead. Why?**

Most likely that environment still exists but is archived. The Claude Tag API (beta, Claude Enterprise organizations only) separates the two cases: writing an archived environment returns `400`, while writing an environment or pool that your organization doesn't have returns `404`.

The setting in question, `environment_id` (**Environment** in claude.ai), decides where Claude's sessions for a Slack channel run. It takes one of two kinds of ID: an active environment, whose ID begins with `env_`, or a self-hosted runner pool, whose ID begins with `ccpool_`. Replace the wiki's ID with that of an active environment or a pool. A restricted pool follows separate rules of its own.